Before swapping in an earlier Claude for M365 store on Windows, an IT administrator has to know which folder Office is reading now. With just the affected Office app running, the Claude pane open, and a test message sent, this PowerShell command prints the matching WebView2 process command lines:

```powershell
Get-CimInstance Win32_Process -Filter "Name='msedgewebview2.exe'" |
  Select-Object -ExpandProperty CommandLine |
  Select-String -SimpleMatch 'Wef\webview2'
```

The current store sits in `Default\IndexedDB` beneath the path that the output gives for `--user-data-dir`.